**Code review: the end of `weather.rb` (MCP Ruby SDK)**

The change under review completes a Model Context Protocol (MCP) forecast tool in Ruby and builds the server, following the weather server tutorial.

```ruby
forecast = {
  latitude: latitude,
  longitude: longitude,
  periods: periods.map do |period|
    {
      name: period["name"],
      temperature: period["temperature"],
      temperature_unit: period["temperatureUnit"],
      wind_speed: period["windSpeed"],
      wind_direction: period["windDirection"],
      detailed_forecast: period["detailedForecast"]
    }
  end
}

text = forecast[:periods].map { |period| period[:name] }.join("\n---\n")

MCP::Tool::Response.new([{ type: "text", text: text }])
```

**Comment 1, on the hash.** Approved. It has the shape that `get_forecast` declares in its output schema: the two coordinates plus a `periods` list, each entry holding the six fields shown.

**Comment 2, on the text.** The `"\n---\n"` separator is right, but only period names are included. This string goes into `content`, the first argument of the response, which is what the model reads. The tutorial formats each period with its name, temperature and unit, wind speed and direction, and detailed forecast.

**Comment 3, on the response.** The hash is built and never returned. Add `structured_content: forecast` as a keyword argument. That field gives applications the same data as JSON matching the output schema, ready for direct use.

```ruby
server = MCP::Server.new(
  name: "weather",
  version: "1.0.0",
  tools: [GetAlerts, GetForecast],
  capabilities: { tools: {} }
)
```

**Comment 4, on the server.** Approved. `MCP::Server.new` receives a name, a version, the tool classes and the capabilities, and both tool classes are listed.